A team of 15 can't all be cleared to sign in to an app that's still in testing, because the list that grants access during testing stops at 10 people. Colleagues aren't included automatically, so each one you want takes a place. In the Claude Console, this list is **Test users**, found on the **Settings** tab of a Sign in with Claude app (beta). Publishing the app and getting it approved is what lets any Claude user sign in.